Category definitions in the Claude Cookbook guide "Classification with Claude" (May 19, 2024) are short lists of the questions, requests, complaints or inquiries that each of the 10 insurance ticket categories covers. Billing Inquiries, for example, includes questions about invoices, charges, fees and premiums. Billing Disputes includes complaints about unexpected or incorrect charges and requests for refunds or premium adjustments. General Inquiries takes questions about company contact information or hours of operation, as well as inquiries that don't fit neatly into other categories.